The placeholder wait in the Compliance API's daily Security posture check is 15 days, the reach of the Activity Feed's daily re-read. After your first run, for decision-table rows 10 and 11, you read the feed again and store and flag a placeholder (a stand-in record) only when nothing arrives in that time. Row 10, an attestation shown with its activity missing, counts from `attested_at`. Row 11, `status` `failed` with a `null` `current_value` and a store that lacks a `control_failed` attestation, counts from the first run that shows that `status`.